`eval/shadow-log.md` is the append-only log in Anthropic's On-Call Kit that holds the shadow-period streak, the count of consecutive helpful diagnoses. It has one row per graded diagnosis, with the columns date, incident, grade, streak, grader and one line. The kit has Claude append the row without asking when a grading session concludes, under rule 8 of the kit's CLAUDE.md. A ⚠️ (partially correct) counts as helpful and continues the streak. A ❌ (wrong) or 🚫 (harmful) resets it, and that row must carry its proposed playbook diff or a link to it.